**Decision Guide: Choosing a Skill in Instagram Insights – Automations.app**

Instagram Insights – Automations.app, a plugin in the Claude marketplace for analyzing professional Instagram accounts, splits its work among skills with separate jobs. The four questions below each point to one of those skills, following the descriptions in the plugin's listing.

**Can the numbers be relied on?** Choose `instagram-insights-data-quality`. This skill validates five things: Instagram Insights exports, authorized API fields, permissions, freshness and metric definitions. It fits cases where the doubt is about the data itself, such as whether an export is current or what a metric means.

**Which results came from paid promotion, and which did not?** Choose `instagram-organic-vs-paid`. Organic performance means results that were not paid for, and this skill keeps it apart from two paid categories: boosted posts and paid Meta Ads reporting.

**How are carousels doing?** Choose `instagram-carousel-performance`. Reach, saves and shares are the measures that it evaluates for Instagram carousels, and it also assesses their creative structure.

**What should be tested next?** Choose `instagram-content-experiments`. Its job is planning, and the experiments that it plans cover Instagram Reels, Stories and carousels. The plans are grounded in Insights data.

Carousels appear under two of these skills, so the wording of the question settles the choice. A request to evaluate carousel reach, saves, shares or structure belongs to `instagram-carousel-performance`, whereas a request to plan a carousel experiment belongs to `instagram-content-experiments`, which also handles Reels and Stories.